**Q: Does it matter which directory I'm in the first time I run `ant apply`? And will it link up with agents I made earlier using `ant beta:agents create`?**

The directory matters. On its first run, the Anthropic CLI's `ant apply` (`ant` 2.18.0 or later) writes `claude-lock.json` wherever you ran the command, so start from the repo root. That file maps your Claude Managed Agents resource files to their IDs, and the next run uses it to update the same resources instead of creating duplicates. Commit it.

As for the earlier agents, no link is possible. A resource created with `ant beta:agents create`, in the Console or with an SDK cannot be adopted. Applying a file that describes one creates a second copy.